**Q: My Foundry resource and Azure credentials are ready. How do I tell Claude Code to actually go through Microsoft Foundry?**

Set `CLAUDE_CODE_USE_FOUNDRY` to `1` to enable the Microsoft Foundry integration, then identify your Azure resource. You can give either the resource name in `ANTHROPIC_FOUNDRY_RESOURCE` or the full base URL in `ANTHROPIC_FOUNDRY_BASE_URL`. Replace `{resource}` with your resource name.

Bash or Zsh:

```bash
export CLAUDE_CODE_USE_FOUNDRY=1
export ANTHROPIC_FOUNDRY_RESOURCE={resource}
# Or provide the full base URL:
# export ANTHROPIC_FOUNDRY_BASE_URL=https://{resource}.services.ai.azure.com/anthropic
```

PowerShell:

```powershell
$env:CLAUDE_CODE_USE_FOUNDRY = "1"
$env:ANTHROPIC_FOUNDRY_RESOURCE = "{resource}"
# Or provide the full base URL:
# $env:ANTHROPIC_FOUNDRY_BASE_URL = "https://{resource}.services.ai.azure.com/anthropic"
```

`ANTHROPIC_FOUNDRY_RESOURCE` takes the resource name alone, never a URL or host name.